`client.beta.agents.create` is the Python SDK call that creates an agent in Claude Managed Agents (beta). An agent defines the model, the system prompt and the available tools, passed as `model`, `system` and `tools` next to a `name`. The object it returns exposes `id` and `version`.

```python
from anthropic import Anthropic

client = Anthropic()

agent = client.beta.agents.create(
    name="Coding Assistant",
    model="claude-opus-5-6",
    system="You are a helpful coding assistant. Write clean, well-documented code.",
    tools=[{"type": "agent_toolset_20260401"}],
)

print(f"Agent ID: {agent.id}, version: {agent.version}")
```